**Org settings vs. managed settings for a Claude plugin rollout: who actually receives the plugin in each case?**

One route follows accounts and the other follows machines. With organization settings on claude.ai, on a Team or Enterprise plan, members receive the plugin on their claude.ai account. It is then available in chat, in Cowork, and in Claude Code sessions that sync from that account. With Claude Code managed settings, the recipient is Claude Code on every machine that receives those settings. In practice, a colleague who only uses chat gets the plugin through organization settings, and a developer whose terminal sessions don't sync from a claude.ai account gets it through managed settings delivered to their machine.